**Send the message first, or open the stream first?**

*Quick one: in Python with Claude Managed Agents, I want text to appear as it's generated. What order do the calls go in?*

Open the session-level stream first, passing `event_deltas=["agent.message"]` to opt that connection in to previews (a beta feature). Send the `user.message` inside the `with` block, then iterate:

```python
with client.beta.sessions.events.stream(
    session.id, event_deltas=["agent.message"]
) as stream:
    client.beta.sessions.events.send(
        session.id,
        events=[
            {
                "type": "user.message",
                "content": [{"type": "text", "text": "List the open TODOs."}],
            },
        ],
    )
    for event in stream:
        if event.type == "session.status_idle":
            break
```

Order matters because a connection opened after a model request has started receives no deltas for that in-flight event, and missed deltas cannot be re-requested. The opt-in covers only this connection, not the whole session.